One Monday, the team behind a library-catalog assistant finds its demo workspace on Claude Platform on AWS archived by a maintenance bot. The bot had broad permissions plus an IAM deny on `aws-external-anthropic:Delete*`, which everyone assumed would stop destructive steps.

Workspaces support archive only, with no hard delete. The action is `ArchiveWorkspace`, covering `POST /v1/organizations/workspaces/{id}/archive`, and `Delete*` does not match it. The bot's call passed the guardrail untouched.

To keep the bot from writing anything under `/v1/organizations/workspaces`, the deny has to cover three actions:

```text
aws-external-anthropic:CreateWorkspace
aws-external-anthropic:UpdateWorkspace
aws-external-anthropic:ArchiveWorkspace
```

That list stops creating, changing, and archiving workspaces. The read actions `GetWorkspace` and `ListWorkspaces` are not part of it, so the bot keeps whatever read access it already had.